Not every failed Claude API stream involves an error event, the in-stream message that reports an error after the 200. When the request fails before streaming begins, the SDK raises the same errors as for a non-streaming call, catchable by code, by status or as a connection failure. When the connection is lost partway through, the API delivers no event, and the usual connection branch can miss the resulting error. In the Python SDK that branch is `anthropic.APIConnectionError`.